**Logs failed the PII check. Can I still use them for my Claude app's eval?**

Yes. When production inputs contain PII (personally identifiable information) that can't sit in a repo, or a retention policy will force their deletion, you have three options.

The first is to commit only identifiers and have the runner, the script that runs your app on each case, fetch the real inputs at eval time. Nothing sensitive ever lands on disk. The second is for the person who owns the data to pull and anonymize a sample themselves. The third is to rewrite each real input into a synthetic one that preserves its shape and difficulty while replacing the identifying content. With that route, the app's owner should see the rewrites before they are used.